`/logout` in Claude Code clears the saved claude.ai login. It also removes the approval previously given to an API key. If you connect to your organization's LLM gateway with a key in `ANTHROPIC_API_KEY`, plan to approve that key again after running the command. An LLM gateway is the proxy an organization runs between Claude Code and the model provider.